The `Dashboard` class in the base template of Anthropic's `/build-dashboard` skill (Data Analyst plugin, `data`) receives data embedded in a `const DATA` array. It keeps `rawData`, `filteredData` and `charts`, and its `init()` sets up filters and renders everything:

```javascript
const DATA = [];

class Dashboard {
    constructor(data) {
        this.rawData = data;
        this.filteredData = data;
        this.charts = {};
        this.init();
    }

    init() {
        this.setupFilters();
        this.renderKPIs();
        this.renderCharts();
        this.renderTable();
    }
}

const dashboard = new Dashboard(DATA);
```

A separate `applyFilters()` method rebuilds `filteredData` from `rawData`, then calls `renderKPIs()`, `updateCharts()` and `renderTable()`.